So that `/brief-section-drafter` writes brief sections in a firm's own manner and not from a generic template, Claude first reads a brief the firm has already written, which need not come from the current case. It takes from that brief the length norms, heading conventions, structure, whether the tone is aggressive or measured, and whether citations follow Bluebook, ALWD or local rules. Claude also asks for the case theory memo when there is one. Both requests make up Part C of the firm-associate path in `/cold-start-interview`, part of Anthropic's claude-for-legal litigation-legal plugin.